**What does the output of `/legal-response` actually look like?**

The `/legal-response` skill, part of Anthropic's Legal Productivity Plugin in the GitHub repository anthropics/knowledge-work-plugins, specifies a fixed layout for the replies it drafts. A heading naming the inquiry type comes first, then To and Subject lines, the response body, an "Escalation Check" section and a "Follow-Up Actions" section:

```
## Generated Response: [Inquiry Type]

**To**: [recipient]
**Subject**: [subject line]

---

[Response body]

---

### Escalation Check
[Confirmation that no escalation triggers were detected, OR flagged triggers with recommendations]

### Follow-Up Actions
1. [Post-send actions]
2. [Calendar reminders to set]
3. [Tracking or logging requirements]
```

Horizontal rules set the body apart from the address lines above it and the two sections below. The skill does not provide legal advice, and qualified legal professionals should review generated responses before they are sent.